# Test plan: qualifying Claude Haiku 5.5 before replacing Claude Haiku 4.5

Claude Haiku 5.5 (`claude-haiku-5-5`) was released on October 7, 2026 as Anthropic's most capable model tuned for high-volume and latency-sensitive work, with a 1M token context window and 128k max output tokens. Swapping the model ID alone is risky, since code written for Claude Haiku 4.5 can break. Run these tests first.

1. **Request field scan.** Search request builders for `temperature`, `top_p`, `top_k`, `budget_tokens` (manual extended thinking), and assistant message prefill. Each can return a 400 error on Claude Haiku 5.5.
2. **Response parsing.** Feed the parser a response that opens with `thinking` blocks. Adaptive thinking is on by default for this model, so the first block may not be the answer.
3. **Thinking text.** If a log or interface shows thinking, confirm that requests set `thinking.display` to `"summarized"`. Without that setting, the text is omitted.
4. **History edits.** Find code paths that change `system`, `tools`, or earlier turns and then send thinking blocks back. Such requests can fail with a 400 error.
5. **Computer use.** Confirm that `computer_20250124` is gone, as it returns a 400 error. Expect the `computer_toolset_20260801` toolset on the Claude API and Google Cloud, and `computer_20251124` on Amazon Bedrock.
6. **Token counts.** Re-measure sample prompts, because the model's tokenizer produces more tokens for the same text.

Code that relied on `budget_tokens` can move to adaptive thinking, which Claude Haiku 5.5 supports with the effort parameter. Repeat the plan on each platform in use. At launch the choices were the Claude API, Claude in Amazon Bedrock, Claude Platform on AWS, Claude Models on Google Cloud (Google managed), and Claude in Microsoft Foundry.